A logistics firm runs a dispatch agent that polls truck locations all day, and old location lookups pile up in its transcript. The developer has heard that the Claude API can clear them, but her code uses the SDK's regular messages calls with no beta set, and she can't tell where the setting belongs.

The feature is context editing, which removes stale tool results and thinking blocks from a long-running agent's transcript. It is in beta, and using it takes three changes:

1. Make the request through `client.beta.messages.*`.
2. Pass the beta `context-management-2025-06-27`.
3. Configure the clearing in `context_management.edits`, giving a strategy type.

For outdated location lookups, the strategy type is `clear_tool_uses_20250919`, which clears old tool results. The other available type, `clear_thinking_20251015`, clears thinking blocks.